**Doesn't SEP-1577 force an error when an MCP server sends `includeContext: "thisServer"` to a client without the context capability?**

That rule was written and then struck out. The Model Context Protocol proposal SEP-1577 (created 2025-09-30) shows, crossed through, a requirement that `sampling/createMessage` MUST throw an error when `includeContext` is `"thisServer"` or `"allServers"` and `clientCapabilities.sampling.context` is missing. The final proposal does not require that error. You may be thinking of the similar rule that survived: an error is mandatory when tools or `toolChoice` are defined and `clientCapabilities.sampling.tools` is missing. For the two context values, what remains is that servers SHOULD avoid them, since future spec releases may remove them. The current MCP specification has the last word on present behaviour.